**Shell, files, screen, browser, memory and search on Google Cloud**

Shell commands, text editing, computer control, browsing, memory and web searches each have a matching tool when Claude is called through Google Cloud's Agent Platform. In that order, they are the Bash tool, text editor tool, computer use tool, browser use tool, memory tool and web search tool. All six fall under tool use, a feature supported by Claude Models on Google Cloud (Google managed).